**A proxy override that changed nothing**

Someone tries to move the MCP tunnel proxy's listen address or certificate paths through Helm values, upgrades, and sees no difference. Anthropic's chart for this Claude Platform research preview always supplies `listen_addr`, `tls.cert_file` and `tls.key_file`, which makes those overrides have no effect. Other fields do reach the proxy configuration file, with `log_level`, `upstream.tls` and `upstream.allowed_ips` among the usual adjustments. The pass-through block for them is `gateway.config.*`.